Forty documents into cataloguing a museum's donated letters, an archival agent has a context window full of transcripts it finished hours ago. Its developer has tried trimming the prompt by hand and keeps cutting details that turn out to be needed later.

The Claude API memory tool, available on all Claude 4 and later models, supports a pattern called just-in-time context retrieval. Relevant information isn't all loaded at the start. The agent writes what it learns, such as correspondents' names and dates, into files under `/memories`, and reads a file back only when the current letter calls for it. The active context then stays focused on the task at hand, which matters in long-running sessions that would otherwise overwhelm the context window.

To enable it, add `{"type": "memory_20250818", "name": "memory"}` to the request's `tools` and implement a handler in the application that runs the file operations Claude requests.